**Moving from the Messages API to Managed Agents: do I copy my `web_search` tool block over, `max_uses` and all?**

No, the two Claude Platform products handle web search differently. With the Messages API, search is something you opt into: a `web_search` tool goes into the request's `tools`, and that tool entry holds settings such as `max_uses`, the domain lists and `user_location`. In Python:

```python
tools=[{"type": "web_search_20250305", "name": "web_search", "max_uses": 5}]
```

Managed Agents starts from the opposite default. Web search is already switched on in the agent toolset, so you have nothing to add. It comes without `max_uses`, `citations` or `cache_control`, though, which means the per-turn search cap from your Messages API requests doesn't carry across.